**An old CLI on a build machine ignores the Google Cloud settings**

A build machine has the project and workspace ID for Claude Models on Google Cloud (Anthropic managed) configured, yet its command-line tool acts as though they weren't there. Age is one possible cause: releases earlier than 1.39.0 pay no attention to these settings and may send requests to the Claude API. Upgrading just past that mark isn't the target. This platform calls for the latest release, meaning 1.43.0 or later of the `ant` CLI.